**`chmod +x` for Claude Code hook scripts on macOS and Linux**

`chmod +x` makes a file executable, and a Claude Code hook script needs that step on macOS and Linux. Take a subagent whose `PreToolUse` hook runs `./scripts/validate-readonly-query.sh` to check each Bash command before it executes. If the script isn't executable, the hook fails instead of blocking anything. Set the permission with:

```bash
chmod +x ./scripts/validate-readonly-query.sh
```